**`Ctrl+T` pinning and idle background sessions**

`Ctrl+T` pins a Claude Code background session so that its process keeps running. Without a pin, the supervisor (the service that hosts background sessions) can stop the process to free resources once the session is finished or waiting for your next message and has been unattached for an hour or more. The conversation remains on disk, and the session picks up where it left off when you next attach or reply. Agent view is in research preview, so its keyboard shortcuts may change.